Why would an Activity Feed rule event for a Claude Tag domain entry show fewer hosts than the entry has, or none at all? A shortened list means that a long one was cut, and the event signals this with `true` in `hosts_truncated`. An organization that uses a customer-managed encryption key, or couldn't be checked for one, gets an empty list regardless of the change. In both cases the affected field is `hosts`, found on `ccr_agent_proxy_rule_created` and `ccr_agent_proxy_rule_updated`. The beta Claude Tag API serves Claude Enterprise organizations only.